The mabl MCP server lists four tools in the Claude marketplace whose names start with assign, export or get:

```
assign_xray_to_mabl_plan
assign_xray_to_mabl_test
export_mabl_test_playwright
get_current_user
```

They appear on the mabl plugin page alongside the analyze, check, compare, create and edit tools. The two assign tools differ in their final word, with one naming a mabl plan and the other a mabl test.